Moving a Claude workload between clouds does not remove the ability to clear tool results and thinking blocks from conversation history. Google Cloud offers it in both forms of Claude Models on Google Cloud, Anthropic managed and Google managed. On the Amazon side it is present on Amazon Bedrock, Amazon Bedrock (bedrock-runtime) and Claude Platform on AWS. Microsoft Foundry and the Claude API complete the list. In all of these places the feature, called context editing, is used through the Messages API and has beta status.